Suppose a Claude application responds too slowly or costs too much to run. A developer might begin by editing the prompt, but prompt engineering is not always the easiest way to meet a latency or cost target. For those two success criteria, the simpler route is sometimes model choice, which means selecting a different model for the task.